Returning `allow` for each file frame is the way to trial file rules in Inference hooks (Claude Enterprise, file checks in beta) while prompts and tool calls stay enforced. A file frame is the request for a verdict on a file. Your AI security server logs the verdict that it would have returned, and starts returning real verdicts once its records look right. There is a cost: failed file frames count toward the circuit breaker, and a trip stops prompt checks too.